Recovering from a deleted user profile takes a new bucket name. If a platform offering Enterprise Frontier Safeguards (EFS) removed a customer's user profile and activation of that customer's bucket is then refused, it first deletes the bucket's registration. Next it registers the customer's bucket again, with the user profile the customer has now and a different bucket name. The customer then needs the new file and commands, which come from **Finish setup**.